Four tools, named `describe`, `execute`, `search` and `teams`, make up the tool list of a Claude marketplace plugin whose listing covers managing contacts and mailing lists, sending transactional emails and working with events. The plugin that provides these four tools is Loops, and its marketplace page is at claude.com/marketplace/plugins/loops.